Smart reports, the Claude Enterprise feature that analyzes a team's use of Claude, come with an allowance of up to 10 reports per organization each month at no charge. A report uses up part of this allowance while it is queued or in progress, not only once it finishes. A report that fails is not counted toward the 10.